# A tool result that stops early in a trace

In a Full content trace of Claude API traffic, a long tool result may show its opening blocks and lack its closing ones. Tool spans lose blocks from the end when their content exceeds the span content limit. Request spans are cut from the other side, giving up the system prompt and the oldest messages first. Either the Anthropic SDK or the API performs the shortening, and it marks the OpenTelemetry span by setting `anthropic.content.truncated` to `true`.